**Q: In the TypeScript version of the Claude Agent SDK, where does the Claude Code binary come from? Can I supply my own?**

There are two places the TypeScript Agent SDK looks for the Claude Code CLI. One is its bundled platform package. The other is whatever path you put in the `pathToClaudeCodeExecutable` option.

So yes, you can supply your own: set `pathToClaudeCodeExecutable` to the location of the executable you want, such as a native install of Claude Code. When you get a "not found" error at startup, those are the two things to inspect: whether the bundled platform package is present, and whether the file at your configured path exists and is accessible to the process.